**My manager wants one figure that sums up our eval tuning on a Claude-powered app. Do I need another run to get it?**

Usually not. In eval hill-climbing (run the eval, read failures, change the app, rerun), the headline is the test-score delta between the baseline and the winning version. With a train/test split, both scores already exist from the per-round runs. Give each a confidence interval, and treat train improvement as supporting detail only.

If you never split the cases into train and test, report the delta over the whole set and label it **directional**. If you chose the optional three-way split, one extra run is needed: the held-back test slice, on baseline and winner only. When the test delta is within noise of zero, say so and recommend not merging.